When Anthropic has verified a developer's identity, plugins from that developer appear in the Claude marketplace under a developer tier called Verified. One developer with this status is MegaScenes. Its vocal-arranging plugin, which combines a person's own voice recording with their accompaniment audio, carries the Verified tier on its marketplace listing and is named Song Generator.